Ingrid is the general manager of a casting and machining business. A long-standing customer has sent a marginal job, and she may want it anyway to keep a foothold in their new program. Her concern is that an automated intake will turn the job down on her behalf.

The customer-inquiry-intake skill in the Claude for Manufacturing plugin gives Claude a short rule for its bid/no-bid step: "Recommend with reasoning. Never decide." The skill does not know about the customer relationship or the strategic reason to take a marginal job, so it is in no position to make the call.

What Ingrid's estimator receives is a recommendation to bid or not bid, with the reasoning behind it. Even a no-bid is never asserted as a decision, and the people at the plant weigh it against what they know.